**An old words-to-tokens estimate that no longer fits**

A manuscript-analysis service lets authors upload an entire fantasy series. Its upload check assumes that 1M tokens holds about 750k words, a rule the developer copied from a project on an older Claude model. A 700k-word series passes the check, and the developer expects it to fit in Claude Sonnet 5's 1M-token context window.

The estimate belongs to an earlier tokenizer, the component that splits text into tokens. On the current tokenizer, introduced with Claude Opus 4.7, 1M tokens is roughly 555k words or 2.5M Unicode characters. Models before Claude Opus 4.7 fit about 750k words in 1M tokens.

At the current ratio, 700k words is well beyond 1M tokens. The developer should rebase the check on roughly 555k words, or on 2.5M characters if counting characters is easier. Both figures are approximate, so the limit should leave some margin.